**Design note: how far to trust the security-guidance plugin**

This note covers what a team can rely on when it adds Claude Code's security-guidance plugin to its workflow, and what must be enforced elsewhere.

*Who reviews.* The Claude instance that wrote a change is never asked to assess it. On each file edit the check is a deterministic string match without a model. The end-of-turn review and the commit review are separate Claude calls, each given a fresh context and a security-focused prompt. Such a reviewer starts from the diff, holds no attachment to the chosen approach, and has one instruction, which is to find problems.

*How findings are filtered.* The deepest layer, triggered when Claude commits or pushes through its Bash tool, looks beyond the changed lines. It reads callers, sanitizers and related files, then decides whether an issue is real before reporting it. Code that looks alarming in isolation but is safe in this codebase produces few false positives as a result.

*What happens to a finding.* It is passed to the writing Claude as an instruction and handled in the conversation. No layer stops a write or a commit, and the review model can overlook issues. The plugin counts as one layer of defense in depth and does not replace the rest of a security program.

*Project rules.* The same limit applies to rules written in `.claude/claude-security-guidance.md`, such as:

```markdown
- Use `crypto.timingSafeEqual` for token comparison instead of `===`.
```

This line guides the reviewer. A violation surfaces as a finding for Claude to fix, without a guarantee that each one is caught.

*Decision.* Rules that need hard enforcement get a hook that blocks the edit or a CI check in addition to the plugin.